**Surprised to see a workflow run start. All I put in my Claude Managed Agents `multiagent` block was an advisor. Bug?**

That's the default behavior. With `"type": "multiagent_20261001"` in Managed Agents (beta; this type isn't available on Amazon Bedrock), `subagents` and `workflows` are both enabled unless you disable them. A block that sets only `advisor` therefore still lets the agent delegate to inline agents (agents it defines itself) and start workflow runs (background programs that run many agents). For an agent that consults an advisor model and does all the work itself, turn both off, as in this Python SDK call:

```python
agent = client.beta.agents.create(
    name="Solo engineer",
    model="claude-sonnet-5",
    system="You implement backend features end to end.",
    multiagent={
        "type": "multiagent_20261001",
        "advisor": {"type": "enabled", "model": "claude-opus-5-6"},
        "subagents": {"type": "disabled"},
        "workflows": {"type": "disabled"},
    },
)
```